**Finding a completed MCP charter to learn from**

An author facing the placeholders of the Model Context Protocol (MCP) group charter template can look at a finished charter for the same kind of group. There is one example for each kind, which matters because sections marked **(WG only)** are required for working groups and optional for interest groups. For an interest group, read the Security charter. For a working group, the one to consult is the Transports charter.